**On-demand compaction: what it reads and who may run it**

On-demand compaction (Claude API beta `compact-2026-09-04`; confirm platform availability first) has a summarizer that always reads the earlier thinking. Its request may name a supported model other than the one holding the conversation. That freedom has a limit for conversations on models with preserved thinking, such as Claude Fable 5.2: thinking in the turns that are kept remains valid only if each compaction request made since that thinking was produced ran on a model with preserved thinking.